**Printing agent replies to a terminal from a Rust Managed Agents client**

A command-line tool that echoes the agent's replies has to unwrap two layers, because in Claude Managed Agents (beta) a message event carries blocks and not a bare string. First it matches the `AgentMessage(message)` event. Then it walks `message.content`, prints `block.text` for textual blocks and skips the other kinds. The pattern that picks those blocks is `BetaManagedAgentsAgentMessageContentBlock::Text(block)`, aliased below as `Block::Text`.

```rust
// use anthropic::types::beta::sessions::events::{
//     BetaManagedAgentsAgentMessageContentBlock as Block,
//     BetaManagedAgentsStreamSessionEvents as Event,
// };
Event::AgentMessage(message) => {
    for block in message.content {
        if let Block::Text(block) = block {
            println!("{}", block.text);
        }
    }
}
```